**Get Bundle Credential with curl**

Get Bundle Credential, part of the Claude API's beta Claude Tag organization API, can be called with curl. The command below reads the Bundle's identifier from `$BUNDLE_ID`, the credential's identifier from `$CREDENTIAL_ID`, and sends the API key in `$ANTHROPIC_API_KEY` as a bearer token. The response contains no secret.

```bash
curl https://api.anthropic.com/v1/organizations/claude_tag/bundles/$BUNDLE_ID/credentials/$CREDENTIAL_ID \
    -H 'anthropic-version: 2026-10-21' \
    -H 'anthropic-beta: experimental-claude-tag-2026-10-21' \
    -H "Authorization: Bearer $ANTHROPIC_API_KEY"
```